Defaulting an absent setting to `false` is a mistake when processing enforced settings from Anthropic's Compliance API. Absence carries a different meaning: the organization's administrators have no control over that setting, either because it is unavailable to the organization or because Anthropic policy governs it. A dashboard needs a distinct "not controllable" state for such cases, and it cannot assume the same rows for every organization. This applies to the `settings` array returned by the effective organization settings endpoint, `GET /v1/compliance/organizations/{org_uuid}/settings`.